**Is the Code tab layout fixed? I'd love the diff next to the terminal instead of flipping back and forth.**

It's fully rearrangeable. Claude Desktop's Code tab consists of panes: chat, diff, browser, terminal, file, plan, tasks, and subagent, and on macOS also the iOS Simulator. You can place them in whatever layout suits you.

To move a pane, grab its tab or the handle along its top and drag. To change its size, drag one of its edges. The pane that has focus closes with **Cmd+\\** on macOS or **Ctrl+\\** on Windows. The pane layout needs Claude Desktop v1.2581.0 or later, so update the app first if you're on an older build.